**How to find the "Update" button for Claude for Android**

Claude for Android, Anthropic's Android app for Claude, is updated by hand from within the Google Play Store app. The route is the one Google itself describes, and the Claude Help Center passes it along for Claude users. This guide follows it one screen at a time, with attention to what to look for at each point.

**Getting in.** Launch the Google Play Store app first. Once it is open, look to the top right of the screen, where the profile icon sits, and tap that icon. These two actions are the start of every manual update done this way.

**Choosing the right option.** After the profile icon, the entry to tap is "Manage apps & device." Its wording says nothing about Claude or about updates, so it helps to remember the label exactly, including the ampersand and the singular "device."

**Opening the list of updates.** On the "Manage apps & device" screen, find the heading Updates available. Beneath it is "See details," and that is the thing to tap. The heading tells you where to look, and "See details" takes you onward.

**Finishing.** Locate Claude for Android and tap the "Update" button beside it. No further step follows in the procedure: that tap on "Update" is the last one.